Three OAuth scopes were advertised as supported for Zoom Whiteboard MCP: `whiteboard:write:whiteboard`, `whiteboard:read:list_whiteboards` and `whiteboard:read:whiteboard`. Each is a permission that an access token can carry. The Zoom plugin, a partner-built Claude plugin in the anthropics/knowledge-work-plugins repository, reports in its authentication and identifiers reference where this list came from, namely the protected-resource metadata for Whiteboard MCP.